Halfway through writing a verification step, an engineer at a podcast-hosting service stops. She has to tell cosign which signer to expect for the software that will let claude.ai reach an episode-analytics MCP server, and she doesn't want to guess.

For an MCP tunnel release in Claude Enterprise, Anthropic's release workflow is the signer, and two flags describe it to cosign 3 or later:

```bash
--certificate-identity-regexp '^https://github\.com/anthropics/(mcp-gateway|tunnel)/\.github/workflows/publish\.yml@refs/heads/main$' \
--certificate-oidc-issuer https://token.actions.githubusercontent.com
```

She passes both flags to `cosign verify` and to `cosign verify-attestation`, for the Helm chart and for the `tunnel-gateway` and `tunnel-client` images. The pattern accepts the `publish.yml` workflow on `main` in either the `mcp-gateway` or the `tunnel` repository. This signing identity can change. When it does, the MCP tunnel releases page gives the new value for `--certificate-identity-regexp`, and she copies it from there.